**Q: My app ran a command Claude asked for through the bash tool and it failed. Do I just drop that turn and retry?**

Tell Claude what happened. The bash tool in the Claude API (`bash_20250124`) is a client tool: Claude sends a `tool_use` block naming a command, your application runs it, and you answer with a `tool_result` block. A failure goes back through that same block. Put the error message in the `tool_result` content and set `is_error` to `true`, which marks the tool call as failed.

The rule covers two situations: a single command that fails, and a bash session that breaks altogether. In both, the content describes what occurred and the `is_error` flag identifies the call as unsuccessful.